# How to set up in-app AWS sign-in for Claude Desktop on 3P

In-app AWS sign-in lets users of Claude Desktop on 3P (third-party inference) authenticate through IAM Identity Center with no AWS CLI. Four string keys control it, all available since version 1.6259.0. The Bedrock Mantle provider ignores all four, so use the standard Amazon Bedrock provider when you need per-user IAM Identity Center authentication.

1. Set `inferenceBedrockSsoStartUrl` (**AWS SSO start URL**). This key enables the sign-in, and it belongs together with the three keys that follow.
2. Enter your IAM Identity Center home region in `inferenceBedrockSsoRegion`.
3. Put the 12-digit AWS account ID that IAM Identity Center assigns to your users in `inferenceBedrockSsoAccountId`.
4. Name the IAM Identity Center permission set in `inferenceBedrockSsoRoleName`. This permission set is what lets users run Claude in the account from step 3.
5. Check that the permission set grants what your service needs:
   - Bedrock needs `bedrock:InvokeModel*`.
   - Claude Platform on AWS needs `aws-external-anthropic:CreateInference`, `sts:GetWebIdentityToken` and `sts:TagGetWebIdentityToken`.
6. Prepare any SSH hosts. A Code session that runs over SSH on a Linux or macOS host signs in with one of that host's own AWS profiles, and the profile has to use the account and role from steps 3 and 4. Every user creates one on the host:

```bash
aws configure sso --use-device-code
```

The command works without a browser on the host.